**Q: How do I point the Zoom Video SDK at the Zoom For Government endpoint from `init`?**

Use the custom web endpoint option, the second of two Zoom For Government (ZFG) approaches in the framework-integrations guide of the Zoom plugin for Claude (anthropics/knowledge-work-plugins). The second argument to `client.init` is the URL `https://source.zoomgov.com/videosdk/1.11.0/lib`, and the options object sets `webEndpoint` to `'www.zoomgov.com'`:

```javascript
client.init('en-US', 'https://source.zoomgov.com/videosdk/1.11.0/lib', {
  webEndpoint: 'www.zoomgov.com',
});
```

The guide's other option is the ZFG-specific package version `"@zoom/videosdk": "1.11.0-zfg"`, initialized with `client.init('en-US', 'Global')`. The guide also says ZFG needs a separate SDK key from marketplace.zoomgov.com.